A solo developer's note-taking add-on for Claude has been live for a while. He has time for one bug fix and one rewrite of his listing, and he doesn't know where either effort matters most. The analytics that Anthropic announced on September 25, 2026 with the directory submission portal cover both decisions, once a plugin is live in the Claude directory. Usage analytics break installs down by product surface and by version, which helps him prioritize fixes and features for the people actually using the plugin. The discovery side reports how often his listing is viewed and which searches bring people to it. He can use those searches and view counts to refine the listing and reach new users.